**Claude Code isn't picking my subagent on its own. What are my options for pushing it?**

There are three, running from a one-off suggestion up to a session-wide default.

1. **Natural language.** Name the subagent in your prompt, with no special syntax. Claude still decides whether to delegate, and typically it does:

```text
Use the test-runner subagent to fix failing tests
```

2. **An @-mention.** Mentioning the subagent with `@` tells Claude to run it for one task.

3. **Session-wide.** The `--agent` flag or the `agent` setting makes the whole session run as that subagent.

Naming the subagent in plain words leaves the choice with Claude, the @-mention is an instruction covering a single task, and the flag or setting applies to the entire session.